An official registry and a private registry can both expose Model Context Protocol (MCP) server metadata, and a single definition covers how either kind does so. That definition is written in OpenAPI format and applies to any registry, not just the one the MCP project hosts. It is called the Registry API Specification, and the MCP Registry Working Group owns it.